**Q: If we're on Claude Team or Enterprise, we qualify for the new projects beta automatically, right?**

Not always. The new version of Claude projects is in public beta on both plans, but some organizations are excluded. These include organizations that:

- have enabled HIPAA
- use zero data retention (ZDR), and ZDR for Claude Code counts too
- use customer-managed encryption keys (CMEK)
- have some custom data retention settings
- use Claude through a third-party provider, with Amazon Bedrock as one example

Custom retention is a partial case: some of those settings exclude an organization, which isn't the same as all of them. The list also names examples of excluded organizations and isn't necessarily complete.